**Managing service accounts and federation on Claude Platform**

*I run identity for our platform team and want federation settings under automation. Which Claude Platform API handles service accounts and the federation configuration?*

Use the WIF Admin API. It manages three kinds of objects on Claude Platform: service accounts, federation issuers and federation rules. It is part of the organization management area, next to the Admin API's member, invite and key management and the workspace operations, but it has its own documentation page. So if your automation needs to manage a service account, an issuer or a federation rule, go to the WIF Admin page on platform.claude.com. For members, invites and keys, the Admin API guide is the place to look.